**Stream Events URL on Claude Platform on AWS**

On Claude Platform on AWS, the Stream Events endpoint of Managed Agents (beta) is served from a host that includes the AWS region. A `GET` request to it returns the session's events as server-sent events. `AWS_REGION` fills in the hostname, and `SESSION_ID` fills in the path:

```
https://aws-external-anthropic.$AWS_REGION.api.aws/v1/sessions/$SESSION_ID/events/stream
```